**How do I authenticate for the end-customer ZDR eligibility check? I'll test on my laptop, then move it to an automated job.**

Those two situations use different credentials. On your own machine, use CLI sign-in. For a workload such as your automated job, use a Workload Identity Federation token with the `workspace:developer` scope. Either way, the credential needs the developer role or higher. These requirements apply to the Claude Platform check that determines which of your platform's own customers ("end customers") are eligible for zero data retention (ZDR). If your job downloads Anthropic's eligibility list, the credential should also belong to the organization that serves your end customers.